Uploading a desktop extension on a Claude Team or Enterprise plan adds it to the organization's connectors. Installation is a separate step: members install the extension, a local MCP server packaged as an `.mcpb` file, in Claude Desktop themselves. An uploaded extension is only for the organization that uploaded it. One requirement applies to the package, which is that the `name` in its `manifest.json` needs to be unique.